The Network requirements topic for Claude Enterprise MCP tunnels describes hostnames, ports, and forward proxy settings. These are distinct from the limits that MCP servers behind the tunnel must fit, such as the rule that the tunnel's proxy connects over IPv4 only and, by default, only to the RFC 1918 private ranges. They are also kept apart from Configuration, the topic that holds proxy settings and Helm chart values.